Priya owns a neighborhood coffee shop, and an AI summary tells her that a permit for sidewalk seating carries a particular fee. She wants to know where the number came from and whether it was reported faithfully. A stretch goal in the regulation research exercise of Claude Academy's AI Fluency for Small Businesses course covers this. She asks the AI to track down the original source for one key regulatory claim in its summary, such as a specific fee, deadline or threshold. Getting a source named is only the first step, because she then goes and verifies it herself. Finally, she compares how accurately the AI represented that source, setting its stated fee beside what the original says.